**Q: How do I fully take a permission away from the Microsoft 365 connector, and does it stop working immediately?**

Revoking a Microsoft Graph permission from the Claude for Government Microsoft 365 connector takes three steps:

1. Clear it under **Access** on every card that uses the application.
2. In the Entra admin center, remove it from the app registration's **API permissions**.
3. Revoke it under **Enterprise applications** > your application > **Permissions**.

Permissions on the **User consent** tab, which members approved themselves, follow Microsoft's own steps at `https://learn.microsoft.com/en-us/entra/identity/enterprise-apps/manage-application-permissions`.

The effect can lag. Claude can keep using a revoked permission until the member's current access token expires, up to about 28 hours later. Revoking the member's sessions can stop it sooner.